Leila is handling an urgent login fix that will take many small commits over an afternoon. Her repository is set to **Manual**, and she has been asking Claude for a review again after every push.

One comment command in Code Review, the managed service that reviews GitHub pull requests, replaces that routine. She posts it as a new top-level comment:

```text
@claude review always
```

It starts a review and subscribes the pull request to push-triggered reviews going forward, which suits a high-priority pull request in a **Manual** repository. If a push leaves the pull request adding and removing the same lines, Code Review can keep the earlier result instead. On a draft, the subscription takes effect once the pull request is marked ready. On a pull request from a fork, each review still needs its own `@claude review` comment.